**`getAllTrialSubscriptions` (Zoom Commerce API)**

`getAllTrialSubscriptions` is the Zoom Commerce API operation behind `GET /commerce/trials`, and it gets the trial subscriptions for a Zoom partner. Paid subscriptions are listed by a different endpoint, `GET /commerce/subscriptions`. Both appear under the Subscription tag of `commerce.md`, the Commerce reference in the partner-built Zoom plugin in anthropics/knowledge-work-plugins. With the base URL included, the trial request is:

```http
GET https://api.zoom.us/v2/commerce/trials
```